`cold-start-interview` is a skill in the legal-builder-hub plugin, published in Anthropic's GitHub repository anthropics/claude-for-legal. It runs a practice-profile interview: it asks the user what kind of lawyer they are, then recommends a starter pack of community legal skills and installs them. The skill's own description makes a broad claim for its role, saying "This IS the cold start for the whole ecosystem" and that it recommends what to install first.